**Raw HTTP client, changed one header, now every call is a 400**

I set `anthropic-version: 2026-10-21`. The body that worked before:

```json
{
  "model": "claude-opus-5-6",
  "max_tokens": 1024,
  "temperature": 1.0,
  "messages": [{"role": "user", "content": "Hello, Claude"}]
}
```

**Answer:** Delete the `temperature` line. Claude API version `2026-10-21` removes the three sampling parameters, `temperature`, `top_p`, and `top_k`. Including any one of them returns a 400 error, and sending the default value, as you do with 1.0, is rejected just the same. The rule holds for Messages requests and for Message Batch requests, so clean those bodies too. If you later adopt an SDK or the CLI, the latest major versions don't have the three parameters at all.